A ski-resort chatbot charges each resort for its own Claude usage. On a busy Saturday one resort's calls return `402`, and the operator would rather absorb the cost than leave guests unanswered.

Under linked billing (Claude Platform OAuth, beta, Claude API), a request refused before Claude starts a reply bills no one. Resending it unchanged after a `402` or `403` doesn't help while the cause lasts; a new connection's first seconds are an exception.

To cover the cost, the operator resends the request as the app's operator service account, not with the resort's access token, and includes:

```json
"billing_policy": { "bill_to": "self" }
```

Sending `billing_policy` requires the beta header `user-profiles-billing-2026-10-01`. This fallback isn't open to an organization that Anthropic has limited to billing customers, because such an organization can't pay for requests itself.